An `@Claude` prompt for Claude Tag is an ordinary Slack message. A user pastes it into the channel where the question came up. Claude then searches either the docs connected to that channel or the channel's history, and it posts progress in the message's thread as it works. The finished answer arrives in that same thread.